# How to page through every credential in a vault (Claude API, curl)

The beta List Credentials endpoint of the Claude API returns a vault's credentials in pages, so a full inventory can take several requests. These steps use curl against `api.anthropic.com`, with the vault's identifier in `$VAULT_ID` and an API key in `$ANTHROPIC_API_KEY`.

**1. Request the first page.** Send no `page` parameter, because omitting it is how the first page is selected.

```bash
curl https://api.anthropic.com/v1/vaults/$VAULT_ID/credentials \
    -H 'anthropic-version: 2026-10-21' \
    -H 'anthropic-beta: managed-agents-2026-04-01' \
    -H "Authorization: Bearer $ANTHROPIC_API_KEY"
```

**2. Choose a page size.** The call above returns at most 20 credentials, which is the default of the optional `limit` query parameter. Adding `limit` changes that ceiling, up to a maximum of 100.

**3. Read `next_page`.** Each response pairs the `data` array of credentials with a token named `next_page`. A null token means that nothing is left to fetch.

**4. Send the token back as `page`.** The names differ in the two directions: the response field is `next_page`, and the query parameter is `page`. With the token stored in `$NEXT_PAGE`, the follow-up request is:

```bash
curl -G https://api.anthropic.com/v1/vaults/$VAULT_ID/credentials \
    --data-urlencode "limit=100" \
    --data-urlencode "page=$NEXT_PAGE" \
    -H 'anthropic-version: 2026-10-21' \
    -H 'anthropic-beta: managed-agents-2026-04-01' \
    -H "Authorization: Bearer $ANTHROPIC_API_KEY"
```

**5. Repeat** steps 3 and 4, using the token from the latest response each time, until `next_page` comes back null.